For the first workspace of a film subtitling service, an admin picked the company's Google Cloud Storage bucket by hand in the Claude Console. For the second, an engineer scripted the same change with only `safeguards_storage`, and the request was rejected. The two routes treat Anthropic Human Review differently under Enterprise Frontier Safeguards (EFS, in beta). A Console save switches it off, which can take up to 2 hours. An Admin API attach alone leaves it on, so the script has to add this entry to `inference_data_privacy` in the same request:

```python
"human_review": {"type": "disabled"}
```

That entry resolves the error code `human_review_on_with_external_storage`. If `error.details.error_code` reads `approval_required` instead, Anthropic has to approve turning Human Review off before the change can go through. Through the API, too, the switch can take up to 2 hours.